Sakura Sokolov founded a small subscription software company and wants to know how particular customers would react to a change, without booking calls with each of them. One option in the Claude plugin marketplace is august, a connector listed under the tagline "Understand your users with august Digital Twins".

A digital twin, in august's sense, is a modeled counterpart of a real user. According to august's listing, the product builds twins of a company's users and trains them on the company's own data, so that each twin thinks, decides and responds the way that person actually would. This fidelity is august's own claim about its product. For Sakura, the practical step is to use the "Add to Claude" button on the listing, connect her company's data and let august build the twins from it.